**Q: We may support both user messaging and a bot in our Zoom Team Chat project. Is there a suggested template showing which settings belong to which?**

Yes. The Zoom plugin's Team Chat environment setup guide, in the anthropics/knowledge-work-plugins repository, says to create a `.env.example` file in the project root:

```bash
# Zoom App Credentials (Required for both APIs)
ZOOM_CLIENT_ID=
ZOOM_CLIENT_SECRET=
ZOOM_REDIRECT_URI=http://YOUR_DEV_HOST:4000/auth/callback

# Chatbot Credentials (Required for Chatbot API only)
ZOOM_BOT_JID=
ZOOM_VERIFICATION_TOKEN=
ZOOM_ACCOUNT_ID=

# Server Configuration
PORT=4000
```

Its comments divide the variables into three groups. The client ID, client secret and redirect URI are marked as required for both the Team Chat API (user-level) and the Chatbot API (bot-level). The Bot JID, verification token and account ID are needed for the Chatbot API only. `PORT=4000` stands alone as server configuration.